Model Context Protocol (MCP) SDK and project repositories each come with their own issue tracker and their own Discord channel. In most of them, GitHub Discussions is turned off and Issues is used instead. The main exceptions to that pattern are the modelcontextprotocol/modelcontextprotocol repository and the registry, which are the places where a contributor can expect to find Discussions.